A logistics company's MCP server works well for dispatchers in the Claude app, who attach route sheets and send saved messages from menus. When Sanjay builds an in-house app with the Claude API and points it at the same server, the route sheets and saved messages are unavailable, although the server's actions still work.

Not every app supports MCP resources (attachable data) and prompts (saved messages). Claude Code and the Claude app support tools, resources and prompts. An app built with the Claude API that connects through the MCP connector, a beta feature that handles the connection, can currently use only tools.

Sanjay's fix is to add a tool for any data Claude needs, such as one that returns a route sheet. Checking which apps will connect is the first step when planning an MCP server.